**A 500 error halfway through release night**

A veterinary clinic group ships a triage-notes plugin to its staff, and tonight's upload came back with a server error. The developer's habit is to rerun the script until it turns green.

With the Plugins API on Claude Platform, that habit can leave duplicates. No endpoint accepts an `Idempotency-Key`, a repeated upload can store the same files twice, and a single version cannot be deleted. After a `5xx`, a lost response, or an error that might follow your own retry, find out what the first attempt stored before going on.

The check depends on the endpoint. After Create a plugin, send the create again and read the response. After Create a version, list the plugin's versions and look for a newer one that is yours. One `5xx` needs no check: `503` with `error_code: "registration_pending"` means that the files were stored.